**The Plugins page under Desktop 3P in the Enterprise Admin Console**

The **Plugins** page under **Desktop 3P** is where the Enterprise Admin Console holds plugin marketplaces for Claude Desktop on 3P. A plugin marketplace is a `marketplace.json` catalog of Claude plugins. The page is reached from **Organization settings**. In its **Plugin marketplaces** area, an administrator clicks **Add**, completes the entry for the marketplace, and then clicks **Save changes**.